**Which ports do the startup probes hit?**

*Terse question. Self-hosted Claude Managed Agents sandbox, Kubernetes, `gateway` or `closed` egress. Ports probed at startup? Same list in both modes?*

Both modes try to reach `1.1.1.1` and `2606:4700:4700::1111`, the internet test addresses, on TCP ports 53, 80 and 443. Every DNS destination is tried on TCP port 53 alone. A successful connection stops the sandbox from starting.

The lists differ in one row. Cluster DNS, meaning the servers named in the pod's `/etc/resolv.conf`, is tested in `closed` mode only, and `gateway` mode skips it. The cluster's API Service and cloud metadata services are tested in every mode.